Requests that a product's back end makes for a customer become billable to the customer's Claude organization only after the back end holds two things: OAuth tokens and the ID of the connection that ties the organization to the product's OAuth app. It gets both from `auth.claude.com` by trading in the one-time code that the browser carries back after the customer's approval. In Linked billing, part of Claude Platform OAuth (beta), this trade is the code exchange.